**Q: I'm new to this. If I have the Paycor WISE Assistant plugin in Claude and I want to know how much paid time off I have left, is ask-wise the part that handles it?**

Yes. Checking a PTO (paid time off) balance is one of the example requests given for `ask-wise` in the plugin's listing in the Claude plugin marketplace. Another listed example is simply saying "ask WISE", where WISE is Paycor's AI-powered assistant.

The skill's scope is wider than time off. According to the listing, `ask-wise` should be used whenever the user asks an HR, payroll, benefits, time or employee-data question. The condition is that the question should be answered from the user's own Paycor data.